**Why does the Go loop over MCP tools check for errors twice?**

*Fairly new to Go. Can I delete one of the checks?*

Keep both, because they come from different calls. When you gather a Model Context Protocol (MCP) server's tools for the beta tool runner in Anthropic's Go SDK, `session.Tools(ctx, nil)` is an iterator that yields a tool and an error on each pass. The conversion, `mcp.NewBetaTool`, then returns its own error.

```go
var tools []anthropic.BetaTool
for mcpTool, err := range session.Tools(ctx, nil) {
    if err != nil { log.Fatal(err) }
    tool, err := mcp.NewBetaTool(mcpTool, session)
    if err != nil { log.Fatal(err) }
    tools = append(tools, tool)
}
```

Here `session` is your open MCP session, and `mcp` is `github.com/anthropics/anthropic-sdk-go/v2/mcp`. The finished `tools` slice is what the runner receives.